**Decision Guide: Reviewing a Broadcast with the Restream Plugin for Claude**

Restream is a plugin in the Claude marketplace for creating and managing live streams. Besides running streams, it offers tools for looking back at a broadcast. The right tool depends on what the user wants to see, and the tool names below indicate their subjects.

**If the question is what viewers wrote,** the plugin lets users read viewer chat messages, and the tool is `list_event_chat_messages`. For a complete copy, the listing says that the full chat history from past broadcasts can be downloaded, which is the role of `get_event_chat_history_download_url`.

**If the question calls for analytics,** there are two event analytics tools. `get_event_analytics_viewers` concerns viewers, and `get_event_analytics_messages` concerns messages. Anyone interested in chat therefore has a choice between the messages themselves and the analytics about them.

**If the question is about transcripts,** the pair of tools is `list_event_transcriptions` and `get_event_transcript`. The first is named for listing an event's transcriptions and the second for fetching a transcript.

**If the user needs the video,** three tools cover recordings and stored files. `list_user_recordings` lists recordings, `get_recording_download_url` is named for a recording's download link, and `list_user_storage_files` lists stored files.

Two of these tools end in `download_url`: one is for chat history and the other is for a recording.